**Q: Can I see who was added to or dropped from one of our Claude Platform workspaces? Ideally also who went looking at the member list.**

Both are in the Compliance API activity feed. Call `GET /v1/compliance/activities` and use the `activity_types[]` filter. Changes to membership are `platform_workspace_member_added`, `platform_workspace_member_removed` and `platform_workspace_member_updated`. Reads have their own types: `platform_workspace_member_viewed` when a single workspace member was viewed, and `platform_workspace_members_listed` when the members were listed.

```
GET /v1/compliance/activities?activity_types[]=platform_workspace_member_added&activity_types[]=platform_workspace_member_removed&activity_types[]=platform_workspace_members_listed
```

The `activity_types[]` filter cannot be combined with `exclude_activity_types[]` in the same request, so pick one approach per query.